"Install as app," the feature that turns Claude artifacts into Mac and Windows apps, was rolling out in beta on all plans as of Anthropic's announcement on November 24, 2026. HIPAA-ready organizations and hybrid deployments can't use it. For Team, it is on by default, with full access off. On Enterprise, it is off until an owner turns it on.